# Questions and answers: two routes to the background in Claude Code

**How does a command become a background task?**

One route is deliberate. For a long-running process like a watch build or dev server, Claude passes `run_in_background: true` to the Bash tool and keeps working. The other route is a timeout: Claude Code can move a foreground command to the background when its time is up. The result then reads, for example, `Command did not complete within its 120s timeout and was moved to the background`, followed by the task ID and the output file's path. Use `/tasks` to list and stop background tasks.

**How long does each route get in an unattended session, such as a CI job or cloud session?**

The clock starts on entering the background. A command started there has 30 minutes, or the `timeout` Claude passed with `run_in_background`, to a maximum of 2 hours. A moved command has 30 minutes from the move.

**What if Claude asked for more time than the foreground ceiling allows?**

The moved command receives the unused part of the request if that exceeds the default, up to 2 hours. With the default ten-minute ceiling and a 60-minute request, 50 minutes are unused, so the command gets 50 and not 30.

**Are the defaults always 30 minutes?**

No. Both are 10 minutes in a run with the `-p` flag whose prompt is passed as text and not with `--input-format stream-json`.

**Can I prevent the automatic move?**

Yes. With `CLAUDE_CODE_DISABLE_BACKGROUND_TASKS=1` set, or in bare mode, auto-backgrounding is off and a command stops at its timeout.